**After compaction, can Claude still look up something from the early messages if it turns out to matter? I figured the server keeps the originals somewhere.**

It can't. Server-side compaction, the Claude API beta feature turned on with `compact-2026-09-04`, puts a summary written by Claude in place of the older messages. From then on, Claude knows only what that summary says about them.

Suppose an agent running on `claude-opus-5-5` found a specific figure in an early tool result, and the summary left the figure out. After the swap, the model has no way to get that detail back from the old messages. If the agent still needs something from before the summary, it has to send that material again in a later request.